When Claude's answers about an image are less accurate than needed, a better prompt can make a dramatic difference. A developer can split the task into smaller steps, add one worked example (one-shot) or several (multi-shot), and spell out guidelines and steps for the analysis. None of these methods is specific to vision. They are the same prompt engineering techniques used for text, as the Claude Academy course on Claude with Google Cloud's Vertex AI teaches.